The federation rule's `oauth_scope` is what to check when a token minted through Workload Identity Federation is refused by a Claude API endpoint. If the exchange at `POST /v1/oauth/token` succeeds and a later API request returns 403, the minted token's scope does not grant access to that endpoint. Compare the rule's `oauth_scope` against the available OAuth scopes.